**`context_management.applied_edits`**

`context_management.applied_edits` is a field in the Claude API response that reports on tool-result clearing. When the `clear_tool_uses_20250919` context edit fires and replaces old tool outputs with placeholders, this field carries details on how many tool uses were cleared and how many tokens were freed. The clearing edit, used with the `context-management-2025-06-27` beta, triggers server-side, so the response is where application code learns what was removed.